**Agents in anthropics/claude-for-legal: plugin and managed-agent forms**

Anthropic's GitHub repository anthropics/claude-for-legal delivers each of its agents in two forms. One is a Claude Code plugin, kept in the vertical directories at the root of the repository. The other is a Claude Managed Agent template, which a platform team deploys behind its own workflow engine. Every directory under `managed-agent-cookbooks` is a deploy manifest. Those manifests reference the canonical system prompt and skills of the matching plugin, which leaves a single source of truth for both forms.